**Document management in grtwo-docs**

grtwo-docs, a plugin in the Claude marketplace that publishes shareable documents, also manages those documents. Beyond publishing, it lets users list their documents and retrieve a document's content by its slug, the identifier used to look that document up. Users can update titles and body text as well, and they can delete documents they no longer need. All of this is done directly from Claude.